An IT manager at a furniture maker learns that several designers use personal Claude accounts and have been linking their work Gmail and Slack to them. She wants work mailboxes and chats to connect only through the company's own Claude organization.

Claude Enterprise has a setting for this: "Restrict verified-domain connectors to your enterprise." Connectors are the links between Claude and services such as Gmail and Slack. With the setting on, Claude accounts outside the Enterprise organization can't connect supported services using an email address on the organization's verified domains. The goal is to keep company data from reaching personal Claude accounts through connectors. It is a safeguard against accidents and does not replace data loss prevention. It applies only to new connection attempts, so the designers' existing links stay connected.